**Q: For returns attribution in Anthropic's returns-analysis skill, am I right that the growth piece is valued at the exit multiple and the multiple piece uses entry EBITDA?**

That is right. The returns-analysis skill in the anthropics/financial-services repository splits private equity returns into three parts:

```
Growth: (Exit EBITDA - Entry EBITDA) × Exit Multiple / Equity
Multiple: (Exit Multiple - Entry Multiple) × Entry EBITDA / Equity
Leverage: Debt paydown over hold period / Equity
```

Growth takes the change in EBITDA and prices it at the exit multiple. The multiple term takes the change in the EV / EBITDA multiple (EV being enterprise value) and applies it to entry EBITDA. Leverage is the debt paid down during the hold period. All three are divided by equity.